Because the valuation numbers were ready early, a research assistant drew the sensitivity grid first and saved it as number one. The person assembling the report now has files whose order says nothing about where they belong.

Task 4 (Chart Generation) of the initiating-coverage skill, in Anthropic's anthropics/financial-services repository, fixes both the name pattern and the numbering rule. Files always use this format:

```
chart_[NUMBER]_[DESCRIPTION].png

Examples:
chart_01_stock_price_performance.png
chart_03_revenue_by_product_stacked_area.png
chart_28_dcf_sensitivity_heatmap.png
```

Charts are numbered sequentially by their position in the report, not by creation order. The assistant's DCF (discounted cash flow) sensitivity grid should therefore be saved as `chart_28_dcf_sensitivity_heatmap.png` even though it was drawn first, and number 01 stays with the stock price performance chart.